A horoscope newsletter saves each generated blurb with a timestamp and the first ten words of the prompt, as a rough way to label which call to Claude produced it. Two blurbs written in the same second from similar prompts end up with matching labels.

The response itself offers something to store. The newsletter uses Claude Models on Google Cloud (Anthropic managed), which is the Claude API run by Anthropic and reached through a Google Cloud project. Successful responses from it carry a header named `request-id`. The developer reads that header from each response and saves its value in a column next to the blurb.

The header is specified for successful responses. The code that records failed calls therefore shouldn't depend on `request-id` being present, and the developer lets that column be empty for them.